A Terraform plan that destroys every resource still in the state, with `prevent_destroy` doing nothing to block it, is what results when the setup file is missing. This risk matters to anyone cleaning up while retiring a Google Cloud bucket that holds Sealed Safety Data. The precaution is to keep the two pieces together: the state, and the setup file used for customer-owned storage in the Enterprise Frontier Safeguards (EFS) beta.